**Design note: piloting Claude for PowerPoint with one department**

**Goal.** The sales operations team revises the same quarterly deck many times before it is approved. The pilot tests whether the Claude for PowerPoint add-in suits that pattern.

**Why this tool fits.** Most of the team's requests touch one or two slides. Claude for PowerPoint edits specific slides without regenerating the rest of the deck, and it iterates on feedback while keeping formatting and template compliance intact. The team's drafts are also heavy with bulleted lists, which the add-in can turn into diagrams or native PowerPoint charts. Where a slide needs information from outside the deck, the add-in can bring in external context through connectors.

**Deployment approach.** An organization admin deploys the add-in from the Microsoft 365 Admin Center in this order:

1. Under Settings, Org Settings, User owned apps and services, the admin turns on "Let users access the Office Store".
2. The admin opens Settings, Integrated apps, Add-ins.
3. A search for "Claude for Microsoft 365" in Microsoft AppSource finds the add-in.
4. The admin assigns it. The choices are the whole organization or specific users or groups, and the pilot uses the sales operations group.

The first step matters because organizations that leave the Office Store setting disabled may find that admin-deployed add-ins do not appear for users.

**What pilot users do.** Deployment is followed by activation on each person's side. Mac users open Tools, Add-ins, and Windows users open Home, Add-ins. They activate the Claude add-in there, sign in, and start working. The admin shares Microsoft's deployment guide with the group for the activation steps.